Submission to the Zoom Marketplace is the final entry a developer ticks off when publishing an app that runs inside Zoom meetings. Earlier entries, alongside the security ones, ask that every SDK call has error handling, that a fallback UI exists for browser preview, and that the app has been tested on multiple screen sizes. All of these belong to the App Publishing Checklist in the in-meeting apps guide of the partner-built Zoom plugin, in the anthropics/knowledge-work-plugins repository.